# Timeline: an Anthropic telemetry destination through a failure and a recovery

This illustrative sequence follows one `anthropic_telemetry_destination`, the OpenTelemetry destination resource of the Anthropic Terraform provider.

**Stage 1: creation.** The collector takes traces on a path other than `/v1/traces`, so the configuration sets `traces.endpoint_url` to the full URL. That URL may have any path and up to 2,048 characters, must share scheme, host and port with the destination's `endpoint_url`, and otherwise follows the same rules. The API uses it exactly as given, with nothing appended.

**Stage 2: reading back.** The resource exposes the read-only attributes `id` (in the form `tdst_...`), `created_at`, `updated_at`, `header_names`, `state` and `delivery_health`. A registered `authorization` header appears in `header_names` by name only, because header values are write-only and never come back.

**Stage 3: a failed delivery.** The collector answers with an error, and `delivery_health.traces.last_error` reads `HTTP error (status 503)`. The timestamp `last_error_at` changes with it, as the two always do. The message omits the collector's response body, and it never holds a header value, a network address or TLS details.

**Stage 4: recovery.** A delivery succeeds. The 503 message and its time remain, since a success does not clear them. Recovery is visible because `last_success_at` is now later than `last_error_at`.

**Stage 5: a different failure.** `last_error` describes only the most recent failed delivery, so a new message takes its place. Possible examples include `timeout`, `connection failure`, `TLS failure`, `temporary DNS failure` and `redirect (status 301)`. Both a nonexistent hostname and an address that isn't publicly routable are reported as `invalid address`.